**My imported project has a folder on it, so why does Claude say it can't see the files when I chat?**

That is expected in Claude Desktop on third-party (3P), the mode that runs against your organization's own inference provider. An import puts a folder on each project it brings over, but Claude in Chat can't read that folder until you add it to the project again. You do this once per imported project, so three imported projects mean three separate folder additions. The control is **Add**, next to **Folder** on the project's page. Keep in mind that your administrator can also limit which folders Claude reads, which is a separate restriction from this one.